Nadia's chat assistant follows two things through an MCP server: messages in a launch channel and messages from her manager. When the manager posts in that channel, only one of the two workflows runs. The client keeps a single global list of IDs already seen and discards the second copy.

Under the MCP Events extension (SEP-3415, Final, created 2026-10-05), deduplication by `eventId` is scoped to one subscription, which is identified by its `name` and `arguments`. The scope stays the same whether poll, push or webhook carries the event. One upstream event that matches several subscriptions arrives on each with the same `eventId`, and that is not a duplicate.

The fix is to track seen IDs per subscription. A repeat within one subscription, for example across polls after a crash and restart, is dropped, while both of Nadia's workflows receive the manager's message.